**A group setting replaces the organization-wide value**

In the Claude Enterprise Plugins API, a group's installation setting for an organization-owned plugin substitutes for the organization-wide value; the two are not combined. With `required` organization-wide and `available` held by the Pilot group, Pilot members get `available`. To expand a plugin from a pilot group to everyone, first set the organization-wide value, then remove the group's setting. These endpoints set and remove either kind of setting:

```
POST /v1/organizations/plugins/{plugin_id}/installation_settings/{target}
DELETE /v1/organizations/plugins/{plugin_id}/installation_settings/{target}
```